Suppose a company keeps several plugin marketplaces in its GitHub organization, `acme-corp`, and wants Claude Code users to be able to add any of them. The administrator can approve the whole organization at once with this `managed-settings.json`:

```json
{
  "strictKnownMarketplaces": [
    { "source": "github", "repo": "acme-corp/*" }
  ]
}
```

The `/*` after the organization name makes the `repo` value an owner wildcard, supported from Claude Code v2.1.223 onward. The surrounding key, `strictKnownMarketplaces`, restricts which marketplace sources users can add and install plugins from.